A solo developer likes to track how often Claude Code hands work to helpers, so her personal settings file has `SubagentStart` and `SubagentStop` hooks that append to a log. Other helpers show up in the log, but web page lookups never do.

Those lookups go through the built-in `web-fetch` subagent, which reads pages for Claude, and it is treated differently. For this subagent, only the `SubagentStart` and `SubagentStop` hooks defined in managed settings run. Hooks of those types in her own settings file are skipped for it.

In any settings file other than managed settings, she should use a `PreToolUse` or `PostToolUse` hook that matches `WebFetch`. Such hooks apply to the pages the subagent fetches, so her log gets an entry for each page. An administrator with access to managed settings can keep using the subagent hooks there.